A teacher building a geography quiz wants the simplest working step first: send Claude one question from Python and print the answer.

The Anthropic Python SDK, installed with `pip install anthropic`, sends a Claude API request through `client.messages.create`:

```python
import anthropic

client = anthropic.Anthropic()

response = client.messages.create(
    model="claude-opus-5-6",
    max_tokens=16000,
    messages=[
        {"role": "user", "content": "What is the capital of France?"}
    ]
)
for block in response.content:
    if block.type == "text":
        print(block.text)
```

This basic request passes three arguments. `model` selects `claude-opus-5-6`, `max_tokens` is set to 16000, and `messages` is a list holding one entry, whose `role` is `"user"` and whose `content` is the question. The client, built with no arguments, finds credentials in the environment: `ANTHROPIC_API_KEY`, `ANTHROPIC_AUTH_TOKEN` or an `ant auth login` profile. The reply arrives as a list of content blocks, so the loop prints only those of type `"text"`.